What status does a connector show after an app review cancels its request? In sign-up from your connector, part of the Signing in with Claude beta, a change to the OAuth app that starts a review cancels any open connector review request. The connectors covered by that request then go back to one of two statuses: **Test link only** or **Not approved**. The app here means the OAuth app of your live server rather than your test app. Ask for the connector review again when the app review has finished.